Rendering an architectural walkthrough takes minutes, so a design studio's agent reports the job as still in progress and delivers the finished result on a later turn. Those turns sometimes come back as a 404.

The agent combines async tools with message threads (Messages API beta, header `message-threads-2026-08-12`). On a continue request, a `tool_result` block with `status: "running"`, or a later `tool_result` block for such a call, can cause `thread_not_found`. The remedy is to send these blocks along with the full conversation in a new create request that includes `system` and `tools`. A create request accepts every result that a request without `thread` accepts.

The same kind of block in a later request can trigger the error again, even right after a replay. The developer shouldn't automatically read that repeat as a sign that the API couldn't store the conversation.